`sampling/createMessage` is the method of `CreateMessageRequest` in version 2026-07-28 of the Model Context Protocol (MCP) specification. It travels from an MCP server to the client and asks the client to sample a large language model (LLM) for the server. The request has two members: `method`, fixed to the string `"sampling/createMessage"`, and `params`, a required object of type `CreateMessageRequestParams`. Sampling is deprecated as of this protocol version (SEP-2577).

```ts
interface CreateMessageRequest {
  method: "sampling/createMessage";
  params: CreateMessageRequestParams;
}
```